**`ccr_session_tags_updated`: a signal without the values**

`ccr_session_tags_updated` is an activity type in the Claude Compliance API's Activity Feed (Claude Enterprise) that reports tag changes on remote sessions. Its content is limited to the IDs of the tag keys affected; neither key text, such as `cost_code`, nor any value is included. Two events don't produce it. Moving a session into or out of a project records no such activity, and retagging a session that a chat continues in is logged as `claude_chat_tags_updated`.